A user whose company details are already saved does not answer the company questions again in legal-builder-hub, provided they confirm those details. Claude shows a single line, "You're [name], [practice setting], at [company], [industry], operating in [jurisdictions]. Right?", and notes that saying "update" changes the profile. After confirmation the cold-start interview goes directly to its plugin-specific questions. The details come from `~/.claude/plugins/config/claude-for-legal/company-profile.md`, the company profile that the plugins in anthropics/claude-for-legal share.